**Saving an eval run by skipping the merge step**

One eval run can be saved in the support-desk example of Anthropic's single-agent-loop-kit by folding two subagents in a single change instead of merging them first. What is given up, the as-tool plan of 2026-10-09 noted, is the safety of an intermediate step that leaves the main agent unchanged. The plan judged the shortcut a fair alternative because both agents are thin: their tools are read-only and their prompts run to 60 and 80 tokens. The pair in question is `orders` and `shipping`.